**Claude Code is in auto mode and my allow rule matches, yet an MCP tool still asks me. Bug?**

Probably not. Auto mode normally has a classifier model review actions for you, and a matching allow rule normally resolves an action immediately, but some calls come straight to you regardless:

- MCP tools marked `requiresUserInteraction`
- Connector tools that your organization set to `ask`, in sessions where that setting reaches Claude Code
- Reads from a network path

Check whether the tool carries the `requiresUserInteraction` mark or whether your organization set that connector tool to `ask`. In either case, an allow rule won't remove the prompt, and the same holds if Claude is reading from a network path.